# Annotated listing: a Claude Message Batches script in PHP, step by step

The Message Batches API accepts a group of Claude message requests as one unit, called a batch. In the listing below, `$client` is the Claude API PHP SDK client, and `$faq` and `$changelog` are message arrays prepared earlier.

```php
// (1)
$batch = $client->messages->batches->create(requests: [
    // (2)
    ['customID' => 'faq',       'params' => ['model' => 'claude-opus-5-6', 'maxTokens' => 1024, 'messages' => $faq]],
    ['customID' => 'changelog', 'params' => ['model' => 'claude-opus-5-6', 'maxTokens' => 1024, 'messages' => $changelog]],
]);

// (3)
while ($client->messages->batches->retrieve($batch->id)->processingStatus !== 'ended') {
    sleep(20);
}

// (4)
foreach ($client->messages->batches->resultsStream($batch->id) as $entry) {
    if ($entry->result->type === 'succeeded') {
        echo $entry->customID, ': ', $entry->result->message->stopReason, "\n";
    }
}
```

**(1) One submission.** A single `create()` call carries both requests in its `requests:` argument. The returned object is kept because its `id` is needed by the two later steps.

**(2) Two pieces per request.** Every element of the list pairs a label with a parameter array. The label sits under `customID`, and the caller picks its value; here the values are `faq` and `changelog`. Under `params` go the settings for that message: the model, `maxTokens` and `messages`.

**(3) Waiting.** The script asks for the batch again and again with `retrieve()`, passing the batch's ID. It leaves the loop once `processingStatus` equals `'ended'`. The 20-second pause is this script's own choice.

**(4) Reporting.** The `foreach` walks through what `resultsStream()` yields. The `if` lets through only entries whose result type is `'succeeded'`, and each of those prints one line: the request's label, a colon, and the stop reason of the response message. Entries with any other type print nothing in this version.